The connector included in the Arfiti plugin for Claude carries the same name as the plugin, Arfiti, and it connects to mcp.arfiti.com. The plugin, listed in the Claude marketplace, brings the Arfiti finance system into Claude, and its listing places this connector among the included components, alongside skills such as arfiti-erp, which operates the Arfiti ERP through the MCP connector.